Federation environment variables give the Anthropic SDK everything it needs to build the `POST /v1/oauth/token` request for Workload Identity Federation, the exchange of an identity provider's JWT for a short-lived Anthropic token. No constructor arguments are needed. This direct path activates only when three things are all set: `ANTHROPIC_FEDERATION_RULE_ID`, `ANTHROPIC_ORGANIZATION_ID`, and one of `ANTHROPIC_IDENTITY_TOKEN_FILE` or `ANTHROPIC_IDENTITY_TOKEN`. The SDK also reads `ANTHROPIC_WORKSPACE_ID`, but activation does not depend on it.

```bash
export ANTHROPIC_FEDERATION_RULE_ID="fdrl_..."
export ANTHROPIC_ORGANIZATION_ID="<organization UUID>"
export ANTHROPIC_IDENTITY_TOKEN="eyJhbGciOiJSUzI1NiIs..."
```